**Q: Anything extra for Android with Claude's widgets?**

Three things. According to Anthropic's December 14, 2026 announcement of Claude's Home Screen widgets, on Android you can also scroll through lists, type directly into a widget, and match the widget to your wallpaper. Anthropic's store orders example shows the first two: the list of orders scrolls, and typing "What sold best today" gets an answer inside the widget. Anthropic describes these three abilities specifically for Android, where widgets require Android 12 or later. The widget feature as a whole launched in beta on iPhone, iPad, and Android.